**Q: The launch-your-agent skill needs my API key at some point. I figured I'd just paste it into the chat when asked. That's the normal way, right?**

No, chat is the one place a key must never go. It is the only hard rule that Anthropic's launch-your-agent skill for Claude Code sets for credentials, and a key that touches a transcript gets rotated.

The skill's approach is "heads-up early, hand over late". Once an API key, connector token or webhook is inevitable, it tells you where to get it and stages everything keyless meanwhile. For the handover it checks your shell environment first and skips the ask if the key is already exported. Otherwise it pre-creates `my-agent/.env` (chmod 600, gitignored). You either paste the key into that file or export it in your own terminal, whichever is quicker.